**Q: I've built plenty of design systems and I'm writing an HTML page for a skill in Anthropic's Small Business plugin. Are font sizes fixed, or can I choose my own?**

They are fixed. The plugin's artifact style guide, which governs the HTML pages its skills produce, defines a seven-step type scale and says to stay on it:

```css
--text-xs: 0.75rem;   --text-sm: 0.875rem;  --text-base: 1rem;
--text-lg: 1.125rem;  --text-xl: 1.375rem;  --text-2xl: 1.75rem;
--text-3xl: 2.25rem;  /* the one big number on a dashboard, sparingly */
```

The steps run from `--text-xs` at 0.75rem, through `--text-base` at 1rem, up to `--text-3xl` at 2.25rem. That largest size has a specific job: it is for the one big number on a dashboard, and the guide says to use it sparingly.